Cache diagnostics fingerprints are the records the Claude API stores so that it can compare consecutive requests and explain prompt cache misses. A fingerprint holds only hashes and token-count estimates; raw prompt content is never part of it. Fingerprints are retained for a limited time, are scoped to your organization and workspace, and are not used for any other purpose.